**Review of a managed configuration change for Claude Desktop on 3P**

The change below is proposed for an MDM (mobile device management) profile in a third-party deployment of Claude Desktop, with values shown in JSON form.

```json
{
  "isLocalDevMcpEnabled": false,
  "mcpScheduledTaskApprovalLifetimeDays": 0,
  "mcpFileUploadsEnabled": true
}
```

**`isLocalDevMcpEnabled`.** The default is `true`, which lets users run local (stdio) MCP servers added in Developer settings. `false` does more than close that option: plugins' bundles and local servers stop, and in Code so do users' and projects' local servers. Hooks, language servers and org-plugins servers continue, and whatever the stopped servers used to check may pass. Because this value arrives by MDM, local `managedMcpServers` entries are limited to the profile's own. Claude Code managed settings usually win over this key without `parentSettingsBehavior: merge`.

**`mcpScheduledTaskApprovalLifetimeDays`.** The value is valid, since the range is 0 to 3,650, and `0` switches off reuse of persistent MCP approvals by scheduled tasks. Leaving it unset would mean no limit, apart from 30 days for folder deletes. It does not revoke allow rules in a user's or project's Claude Code settings, where earlier approvals were usually saved. Those rules work in Code until they are removed.

**`mcpFileUploadsEnabled`.** Available since 19.28495.0, it lets Claude send session files to `http` entries of `managedMcpServers` that accept uploads. Destinations are the server's host or a host named without a wildcard in `allowedEgressHosts`. Servers can keep what they receive.